AgentPhone's messaging capability lets an agent both send and receive messages, and it supports threads, replies, media and group chats. It is one of the capability groups that the AgentPhone connector, listed in the Claude marketplace, exposes over MCP (Model Context Protocol). Its tools include these four:

```
send_message
get_messages
get_conversation
list_conversations
```